`binder-gauntlet/DECLARED-USE-CASE.md` is a file in the Binder Gauntlet guide, which lives in Anthropic's GitHub repository anthropics/life-sciences and covers designing and checking de novo miniprotein binders. It holds a template declared use case statement titled "computational design and in-silico screening of protein binders". According to the file, the program that issues the grant reviews an organisation's traffic against its declared use case. The adopting organisation therefore has to make the statement accurate for itself, adapting the bracketed parts without widening it to cover work it is not doing.